With limited reading time, a chief information security officer (CISO) at an insurance company wants to split a long document among his staff and keep only the parts meant for him. Anthropic's guide "Zero Trust for AI agents" says how to divide it. Parts I and II are aimed at CISOs and security leaders, and give them the threat landscape and compliance context they need. Parts III, IV, and V are implementation guidance for architects and engineers. The CISO can read the first two parts himself to understand the threats and the compliance picture, then pass the last three to the architects and engineers who will design and build the company's agent deployments.